One mandatory string, one optional string limited to two choices, and `additionalProperties` turned off: those constraints describe the arguments of a simple weather tool on the Claude API. The mandatory string is `location`, and the optional one is `unit`, either `celsius` or `fahrenheit`. Expressed in Python as the `input_schema` of `get_weather`, with strict tool use enabled to enforce it:

```python
tool = {
    "name": "get_weather",
    "description": "Get the current weather in a given location",
    "strict": True,
    "input_schema": {
        "type": "object",
        "properties": {
            "location": {"type": "string"},
            "unit": {"type": "string", "enum": ["celsius", "fahrenheit"]},
        },
        "required": ["location"],
        "additionalProperties": False,
    },
}
```